**I'm new to the Zoom plugin for Claude and my calls keep failing on auth. I figured I'd start with the webhooks skill, since my app receives webhooks. Is that the right place to begin?**

No. The plugin's Token and Scope Troubleshooting guide puts webhooks last and marks that skill as optional. Its order is:

1. **zoom-oauth**, to understand which grant type you are using and why.
2. **zoom-rest-api**, to connect the failing endpoint to the scopes and app type it requires.
3. **zoom-webhooks** (optional), to check that you are validating incoming webhook requests correctly.

So begin with the OAuth skill, move to the REST API skill, and bring in the webhooks skill only as a final, optional check.